**I want to add up what each Managed Agents thread cost. Is `list_cost` in the archive response a number?**

It is an object. In the example response for the Claude API's Archive Session Thread endpoint (beta), `usage.list_cost` looks like this:

```json
"list_cost": {
  "amount": "2500",
  "currency": "USD"
}
```

`amount` is a string, so convert it before doing arithmetic, and `currency` names the currency. The value is the thread's cumulative cost at public list rates, and it is absent until cost tracking is available for the thread.

Summing threads will not exactly match the session's `usage.list_cost`. Each figure is rounded to the nearest cent independently, and the session figure also includes session runtime. The session figure is authoritative, and a budget is enforced against it.